Rockhopper MCP, which connects governed spreadsheets, presentations and documents to an AI assistant, includes a group of tools concerned with versions and change history. The Claude marketplace listing names them as follows:

- `create_version`
- `get_file_versions`
- `get_cell_history`
- `get_unattributed_changes`
- `discard_changes`

They appear among the 24 tools listed for Rockhopper, next to tools for comments, reviews, file search and account linking.